**Where does the workspace ID show up when I fetch an API key via Anthropic's Admin API? I was looking for it at the top level.**

Look inside `scope`. The Admin API's Retrieve API Key endpoint, `GET /v1/organizations/api_keys/{api_key_id}`, returns an `APIKey` object, and in the example response `scope` is a nested object:

```json
"scope": {
  "type": "workspace",
  "workspace_id": "wrkspc_01AbCdEfGhJkLmNpQrStUvWx"
}
```

For this example key, the scope's `type` is `"workspace"` and `workspace_id` is `wrkspc_01AbCdEfGhJkLmNpQrStUvWx`. The example has no top-level `workspace_id` field, so code written against it should read the value from within `scope`. You need an Admin API key to make the request.